# Decision guide: watching and leaving Claude Code sessions

Each choice below rests on behavior from Claude Code 2.1.295 (October 8, 2026).

## You want to know when a session needs attention

**If your terminal implements the Program Status Protocol (OSC 7501),** let it do the job. Support added in this release lets such a terminal show whether Claude Code is working, waiting on you, or done.

**If you write a mod,** meaning extension code that calls Claude Code's `$` API, and want your own alert, call `$.ui.notify`. The notification is native, travels through the user's own notification setting, and the call says which channel sent it. For a list to act on afterward, give each `Button` children. Strings and `Text` are accepted, so a row with a chip or dim detail stays one pressable.

## You want to step away from a background session

The table applies at the idle prompt of an attached background session with a pending `/loop` wakeup.

| Goal | Key | Result |
|---|---|---|
| Leave and keep the loop | Ctrl+C twice | You detach and the loop keeps running |
| End the loop | Esc | The loop stops |

The release changed Ctrl+C so that it leaves the pending wakeup alone.

## `claude agents` was stopped with its background service

This case applies on macOS, or on Linux without the service installed. Running sessions stop in about a minute, and a notice says so. Run `claude agents` again within that time if the sessions should continue. Do nothing if they should end.